**How to set up, test and debug the Claude Code Security Reviewer**

The Claude Code Security Reviewer (anthropics/claude-code-security-review) is a GitHub Action that reviews pull requests for vulnerabilities. Its README recommends the Claude Security plugin's GitHub Action instead, and warns that this action is not hardened against prompt injection attacks and should only review trusted PRs.

**1. Install it.** Follow the README's Quick Start guide by adding this to `.github/workflows/security.yml`. The action handles all dependencies automatically.

```yaml
name: Security Review

permissions:
  pull-requests: write  # Needed for leaving PR comments
  contents: read

on:
  pull_request:

jobs:
  security:
    runs-on: ubuntu-latest
    steps:
      - uses: actions/checkout@v4
        with:
          ref: ${{ github.event.pull_request.head.sha || github.sha }}
          fetch-depth: 2
      
      - uses: anthropics/claude-code-security-review@main
        with:
          comment-pr: true
          claude-api-key: ${{ secrets.CLAUDE_API_KEY }}
```

The API key needs to be enabled for both the Claude API and Claude Code usage. The README also recommends the repository option "Require approval for all external contributors", so that workflows run only after a maintainer has reviewed the PR.

**2. Scan one pull request locally.** For a local run of the scanner against a specific PR, read the evaluation framework documentation at `claudecode/evals/README.md`.

**3. Run the tests.** The test suite validates the project's functionality:

```bash
cd claude-code-security-review
# Run all tests
pytest claudecode -v
```

**4. Get help.** When you have an issue or a question, the README offers two routes. You can check the GitHub Actions logs for debugging information, or you can open an issue in the repository.